Bore diameters on one cell have been creeping upward for some time. A process engineer is tempted to call only today's shift affected, since that boundary is easy to draw and keeps the count small.

For a drifting process, the `ncr-writeup` skill in Anthropic's Claude for Manufacturing plugin defines the suspect scope of a nonconformance report as a time window. Each end of that window is bounded by whatever evidence is actually available, not by convenience. The skill reasons from the cause outward, asking what the suspected mechanism could have touched, and a drift touches parts made over a period of time. A shift change serves as a boundary only if the evidence supports it, so the engineer places both the start and the end where his evidence puts them.